**One gateway, many servers: why one list entry catches them all**

A logistics company routes a dozen internal tools through one gateway host, each tool under its own path. Devraj, the platform engineer, wanted Claude Desktop on 3P (third-party) to connect only to the shipment-tracking tool, so he listed the gateway's host with no path. Plugins could then reach every tool behind that gateway.

The setting he used, `allowedPluginMcpServers`, and its counterpart `deniedPluginMcpServers` choose which remote MCP servers from plugins sessions connect to. In both lists, an entry with no path covers the whole host. On a gateway that many servers share, a host-only entry therefore applies to all of them, whether it allows or denies.

Devraj should enter each server's whole address, path included: the tracking server's full address, such as `https://gateway.example.com/tracking`, rather than only the gateway's host.